**Q: My product calls the Claude API for several jobs: debugging code, analyzing reports, and tagging support tickets with a one-word category. Where will thinking actually pay off?**

Expect the gains in the debugging and the analysis. Thinking, the reasoning Claude does before it answers, is most useful when getting to the answer takes steps. Math, coding, analysis, and agent work are the typical cases. Your ticket tagging is the opposite kind of job. A short label, like a simple lookup, gets little benefit from thinking, and Claude thinks little about such requests. A quick test for any new feature is to ask whether the answer depends on working through steps. If it does, thinking is likely to help.